The plugins page in claude.ai and the Claude desktop app (claude.ai/customize/plugins) gives three ways to add a plugin. First, select a plugin listed on the page, read what it contains, and select Add. Second, use Add > Add marketplace to bring in a marketplace, which is a Git repository that contains plugins. Third, use Add > Upload plugin to upload a plugin file. Anthropic's directory checks don't cover plugins from a marketplace URL or an upload, so use those two routes only for sources you trust.